**A morning digest bot**

Every weekday a small Rust bot posts a summary to the team chat at Jonas's company. He wants to add the messages that come out of compliance review on Claude Platform, and he planned to fetch each one separately by its identifier. The API calls these messages notices, and the Anthropic Rust SDK reaches them through the beta resource `client.beta().compliance().review().notices()`.

That resource has exactly one method, `list(NoticeListParams)`. It sends `GET /v1/compliance/review/notices`, and awaiting it returns `Page<BetaComplianceReviewNotice>`, a page whose entries are notices. Because no method retrieves a single notice, Jonas drops the fetch-by-identifier plan and builds the digest from what `list` returns.

```rust
// params is a NoticeListParams;
// awaiting yields Page<BetaComplianceReviewNotice>
client.beta().compliance().review().notices().list(params).await
```